Create the workspace first, then plan. That order applies to the Anthropic Terraform provider on Claude Models on Google Cloud (Anthropic managed) and Claude Platform on AWS, because the workspace that the provider acts in has to exist before `terraform plan` runs. The provider block identifies it with `workspace_id`, used there in place of `organization_id`. To find out what your cloud credentials can reach, look at your cloud's IAM, since `workspace_id` doesn't decide that.